# Reference Card: Keys and Trigger Words in Early Claude Code

Several 0.2.x releases of Claude Code, Anthropic's agentic coding tool for the terminal, gave new meaning to particular keys, characters and words. The table lists each input with the release that added it and the effect it had at that release.

| Input | Release | Effect |
|---|---|---|
| `/vim` or `/config` | 0.2.34 | Enabled Vim bindings for text input |
| 'think', 'think harder', 'ultrathink' | 0.2.44 | Asked Claude to make a plan with thinking mode |
| Tab | 0.2.47 | Auto-completed file and folder names |
| Shift + Tab | 0.2.47 | Toggled auto-accept for file edits |
| '#' at the start of a message | 0.2.54 | Quickly added to Memory |
| ctrl+r | 0.2.54 | Showed the full output for long tool results |

**Two shortcuts on one key.** Tab and Shift + Tab both arrived in 0.2.47 but did unrelated jobs. Tab alone completed a name, while Shift + Tab switched auto-accept for file edits on or off.

**Words in the message.** Thinking mode was requested by what the user said. The 0.2.44 changelog entry reads "just say 'think' or 'think harder' or even 'ultrathink'".

**Position of the '#'.** The Memory shortcut was described as starting a message with '#', so the character went first.

**An optional editing mode.** Vim bindings were something the user enabled, by either of the two commands listed.

Version 0.2.54 carried one further change that had nothing to do with keys: it added support for the MCP SSE transport.